**Should I write a converter from MCP tool schemas to Claude tools in Go?**

*I figured I'd need an adapter that translates my MCP server's tool definitions and results into the Claude API format. Any tips before I write it?*

Don't write it. The Anthropic Go SDK already turns an MCP server's tools into tools for its beta tool runner, the helper that runs the tool use loop for you. You have no need to convert the schemas or the results by hand.

Install the helper package first:

```
go get github.com/anthropics/anthropic-sdk-go/v2/mcp
```

Its `mcp.NewBetaTool(mcpTool, session)` function takes one tool from an MCP server along with the open MCP session. The tool it returns goes into the `[]anthropic.BetaTool` slice that you pass to `client.Beta.Messages.NewToolRunner`.